A tester named Tomasz has just been handed a colleague's copy of the meeting dashboard example from the Zoom plugin in anthropics/knowledge-work-plugins. He needs to know where it listens and which addresses to try. The server answers both questions when it starts: it calls `app.listen(3000, ...)`, logs "Server running on port 3000", and prints its three endpoints.

```
GET  /api/meetings/:id        - Fetch & track meeting (zoom-rest-api)
GET  /api/meetings/:id/status - Get meeting status
POST /webhooks/zoom           - Webhook receiver (webhooks)
```

The names in parentheses are the plugin skills behind each route. The first endpoint pulls a meeting's details from Zoom and begins tracking it. The second reports what the server currently knows about that meeting. The third is the address where Zoom delivers meeting events. Tomasz calls the first endpoint on port 3000 with a meeting ID, then checks the second.